**I'd like staff to read from Slack through Claude, but not have Claude act without a check. Is it all-or-nothing, and can I limit it to one department?**

It isn't all-or-nothing. Connectors link Claude to systems such as Slack, and in a Claude Team or Enterprise organization, Owners decide which ones are available at all. They also set what each connector may do, action by action, with three choices: always allow, needs approval or blocked. You could always allow one action, require approval for another and block a third. Limiting by department depends on your plan, since deciding which groups get which connectors is available on Enterprise only. These are Owner decisions, so if your role is Admin, pair up with an Owner.